The company rewrote its handbook in the spring and reshuffled two departments over the summer. Now an HR business partner, helping counsel with a complaint about conduct from the previous year, is unsure whether to send the current documents or the old ones.

The older ones are what the HR sources checklist asks for. In the employment-legal plugin of Anthropic's claude-for-legal repository, the internal-investigation skill ties two items on that checklist to the time of the alleged conduct:

```yaml
  - id: 8
    source: "Relevant policies — harassment, code of conduct, reporting
             procedures (version in effect at time of alleged conduct)"
    status: open
    notes: ""
  - id: 9
    source: "Org chart and reporting relationships at time of alleged conduct"
    status: open
    notes: ""
```

So the partner gathers the harassment policy, code of conduct and reporting procedures in the versions then in effect. The org chart and reporting relationships are likewise taken as they stood before the reshuffle.